The Qlik listing for Claude, available in the Claude Marketplace, goes beyond querying data in a Qlik Cloud tenant and includes the management of governed assets. Its examples of such assets are glossary terms, master dimensions and measures. The listing also states that users can trace lineage end-to-end.